# Decision guide: what your starting point means for the unified HIPAA configuration

On Claude Enterprise plans, the unified HIPAA configuration lets a Business Associate Agreement (BAA) cover chat, local Claude Code and Cowork, and several cloud features. Three starting points lead to different decisions.

**You already have the Claude Code and Cowork (local mode) HIPAA configuration.** This move changes the least. At most four settings switch off: network egress whose terms no Owner accepted (your domain list survives), the built-in GitHub integration regardless of accepted terms, "Always allow" for connector tools that make changes, and connectors with unaccepted terms, whose tool permissions become Blocked. Local Cowork, the Code tab, code execution, Skills, and Claude in Chrome are untouched, and the move itself deletes no local work, though existing cleanup continues. Unified Claude, cloud sessions, cloud scheduled tasks, and Remote Control begin off until an Owner enables them.

**You have never enabled HIPAA.** When the Primary Owner enables it, the unified configuration arrives in the same step, and organization settings offer no way to undo it. Read the BAA and Implementation Guide first. You get every change of the chat-only move and more: all connectors, built-in integrations, desktop extensions, network egress, cloud sessions, Remote Control, and cloud scheduled tasks turn off, and some default connectors are removed. Only unified Claude, with code execution, can stay on, and only if members could already use it. Computer use, feedback, ratings and surveys, and sharing chats externally become unavailable.

**You have zero data retention (ZDR) for Claude Code.** Your BAA covers Claude Code (local mode) through ZDR, but not Cowork, unified Claude, cloud sessions, cloud scheduled tasks, or Remote Control. To keep access through ZDR, don't apply the configuration. It is meant to replace ZDR but doesn't remove it, so contact your Anthropic account team before changing anything.